**Tools field in the Console agent builder: what goes in it?**

Two kinds of things: a pre-built agent toolset and MCP tools. In the Claude Console's visual builder for Claude Managed Agents, which is in beta on every model, Tools is the part of the agent definition that extends the agent's capabilities using those two sources. It is one of four fields, alongside model and system prompt, MCP servers, and skills. The remote MCP servers themselves are added by URL in the MCP servers field. After you choose tools, a test session in the Console's inline session runner shows whether the selection produces the behavior you expect.